A sourcing lead asks for quotes on a machined housing whose drawing carries ITAR or export-controlled technical data, and he asks which of his suppliers would be allowed to see it. Under the supplier-quote-request skill, part of the Claude for Manufacturing plugin in anthropics/claude-plugins-official, restricted data in scope is a blocking gate, and it applies before the RFQ package (the request for quotation sent to suppliers) is assembled. Claude is told not to assess whether any supplier is eligible. The skill routes the matter to the person who owns it at the plant instead. Like the skill's other hard stop, the drawing revision check, this gate blocks rather than warns and is not overridable in conversation.